A ferry operator's Go service looks up boarding rules and wants to hand one passage to the Claude API alongside a passenger's question. Its developer has filled in a struct with the passage's address, heading and text, and now has to work out how that struct goes into the message next to `anthropic.NewTextBlock(...)`.

Retrieved text travels as a `search_result` block, and the Anthropic Go SDK builds that block as a union value: one wrapper type in which a named field selects the kind of block. The wrapper is `anthropic.ContentBlockParamUnion`, the field is `OfSearchResult`, and its value is a pointer to `anthropic.SearchResultBlockParam`, so the `&` is part of the shape.

```go
block := anthropic.ContentBlockParamUnion{OfSearchResult: &anthropic.SearchResultBlockParam{
    Source:    "https://ferry.example.com/boarding",
    Title:     "Boarding rules",
    Content:   []anthropic.TextBlockParam{{Text: "Vehicles check in 45 minutes before departure."}},
    Citations: anthropic.CitationsConfigParam{Enabled: anthropic.Bool(true)},
}}

msg := anthropic.NewUserMessage(block, anthropic.NewTextBlock("When do cars check in?"))
```